Fable and Mythos models are among those that support parallel tool use, the Claude API behavior in which a single response may include calls to multiple tools. Three Fable models have support: `claude-fable-5-2`, `claude-fable-5-1` and `claude-fable-5`. Four Mythos models do as well: `claude-mythos-5-2`, `claude-mythos-5-1`, `claude-mythos-5` and `claude-mythos-preview`.